Some Messages API requests cannot force a consultation with the advisor model, for example because the executor model (the one carrying out the task) rejects forced tool use. A developer using the beta advisor tool then has to ask for the call in the prompt, and should measure the resulting call rate because asking may not produce a call. For executors other than Opus, the technique is called the mid-conversation nudge: a reminder added as a user message. For an Opus executor, follow Anthropic's guidance on increasing advisor calls on Opus executors instead.